During early testing, a brewery's tasting-note generator was given a loose match ending in an asterisk, which let neighboring services in too. Launch is near, and the developer wants only this one program admitted and its access to lapse after a set time.

Both controls live on the federation rule in Workload Identity Federation with Idira Secure Workload Access (SWA). The rule decides which workloads can exchange a JWT-SVID, SWA's short-lived identity token, for an Anthropic access token. Put the workload's full SPIFFE ID in `subject_prefix`, and set `token_lifetime_seconds` to limit how long access tokens last. The relevant fields look like this:

```json
"match": {
  "subject_prefix": "spiffe://prod.example.com/k8s-nodegroup/ns/my-namespace/sa/my-service-account",
  "audience": "https://api.anthropic.com"
},
"token_lifetime_seconds": 600
```

A `*` belongs in `subject_prefix` only if part of the ID changes. The generator's ID is stable, so the asterisk goes.